A pilot group has just started using Claude, and Nadia, a tenant administrator, has been told to hold it to $200 in any five-hour stretch and $1,500 in a week. She has never entered such a limit before.

Claude for Government handles this with **spend caps**, set on the Billing page of the tenant admin area:

1. Find the billing account that the pilot organization is linked to and go to its **Spend caps** section.
2. Click the organization's row to expand the editor.
3. Enter a dollar amount for the **5-hour cap**, the **7-day cap**, or both. Nadia enters 200 and 1500.
4. Click **Save caps**.

The change takes effect immediately. The caps count usage on self-managed seat tiers only, and the Billing tab is visible only when credits apply to the tenant.